**Q: I'd like to check my Claude Code color theme and keyboard shortcuts into our repo's `.claude/` folder so the team gets them. Same for the notes Claude keeps about the project. Is that how it works?**

No. All three exist only at global scope under `~/.claude/`, and none of them is committed:

- `keybindings.json` holds custom keyboard shortcuts.
- `themes/*.json` holds custom color themes.
- `projects/<project>/memory/` holds auto memory, the notes Claude writes to itself across sessions.

Auto memory can be confusing because each project gets its own memory directory, yet that directory sits under `~/.claude/projects/` rather than in the repository. For project context that teammates should share, use a committed `CLAUDE.md` at the repository root.